**Writing test prompts that exercise web fetch**

*QA engineer here. I need one prompt that triggers a fetch and one that doesn't, for a Messages API app on `claude-opus-5-6` with the web fetch tool. What separates them?*

The deciding factor is whether the request points at a specific page or document. For the positive case, use "Summarize this article: `<url>`" with a real address. A URL in the conversation or in a previous tool result gives `claude-opus-5-6` a page to fetch. For the negative case, use "What are best practices for REST API design?" General-knowledge and open-ended questions that reference no particular page are answered directly.

A third case is worth covering: the user names a resource without its URL. Claude can fetch that when the web search tool is also enabled.